**How do I audit whether a host I blocked in Claude Tag is still reachable from some channel?**

Review four places, since a block in one Bundle can be bypassed elsewhere:

- Every Bundle's allow entries. Include wildcard entries such as `*` and `*.example.com`, not just ones naming the exact host.
- Every Bundle's credentials, because a matching credential can also let a request through.
- Each channel's own Bundle. Open it in claude.ai, as the API has no way to read it.
- Each channel's environment, which governs certain requests that domain entries don't cover.

A script built on `GET /domains` in the Claude Tag API (beta, Claude Enterprise organizations only) therefore can't complete the audit alone.